**Error: "tool_use ids were found without tool_result blocks immediately after"**

This Claude API error message points to the formatting of tool results in the message history. On seeing it, check how the `tool_result` blocks are arranged. The formatting rules require them in the user message directly following the assistant message with the `tool_use` blocks, with no message in between, and at the start of that message's content array, before any text.